While preparing a write-up for Anthropic support about a seat problem, Tomasz noticed that the text Claude had produced mentioned details of his deployment, and that several members' addresses had turned into a bracketed placeholder. He wondered whether something had broken.

Nothing had. Tomasz was using Ask Claude, the question panel in the Claude for Government admin portal, and had clicked **Draft a support case**. A draft made this way can include what Claude read from the portal. Each email address that the administrator didn't type appears as `[email address]`. That replacement is for addresses Tomasz didn't enter himself.

Ask Claude doesn't send the draft. Tomasz sends it by clicking **Copy and open Support** and pasting it into Anthropic's support chat, at which point it leaves the Claude for Government FedRAMP High boundary. He can read the draft over before he pastes it.